**Troubleshooting: a draft preferences summary remains in the Instructions field of Claude for Outlook**

*Symptom.* The Instructions field in the add-in's Settings holds a line you did not write, set between two marker lines, although learning draft preferences is off.

*Cause.* Claude for Outlook can learn draft preferences from your edits to drafts. The feature is off unless Anthropic turns it on. During any period when it is on, the add-in saves your edits on the device, sends them to the deployment's model endpoint to build the preferences, and writes a summary into Instructions. Switching the feature off cleans up nothing: saved edits, saved preferences, and the summary all remain.

*Is the summary being sent?* The Instructions field goes out with every Outlook chat request. So does any text you wrote or allowed in the Writing style field, and a style guide built from sent mail if you are the user who agreed to build or use it. With learning off, requests omit the summary as long as it is still one line between its two marker lines. After edits to those lines, the add-in may fail to recognize the summary, and it then sends the summary with the rest of the field.

*Fix.* Delete the summary in Settings.

*A similar-looking block.* Add-in versions from April 13 to 17, 2026 wrote a short writing-style note into Instructions, also between two marker lines. Chat requests leave that note out.